Priya teaches an evening web design class, and her students find accessibility rules hard to remember as one long numbered list. She wants a small set of categories to hang the rules on. The accessibility-review skill, part of the Design plugin in Anthropic's knowledge-work-plugins repository, contains a quick reference for the WCAG 2.1 AA accessibility standard that sorts its criteria under four headings: Perceivable, Operable, Understandable and Robust.

Each heading collects related checks. Perceivable holds alt text, semantic structure and contrast. Operable holds keyboard access, focus order, visible focus and touch target size. Understandable holds predictable behavior on focus, error identification and input labels. Robust holds a single item, which asks for a name, role and value for all UI components. The skill's audit report uses the same four headings for its findings tables, so Priya's students would meet them again when reading an audit.